A customer success manager marks his message to engineering "URGENT" in capital letters. The engineer who reads it has three other urgent items and no way to tell whether this one is due in an hour or by Friday.

The customer-escalation skill from Anthropic's customer-support plugin addresses this in its fourth best practice: "Set and communicate a deadline — urgency without a deadline is ambiguous." The advice has two parts. The person escalating settles on a deadline, and then tells the receiving team what it is.

The skill's severity shorthand gives a rough scale to work from: Critical issues need immediate attention, High issues need same-day attention, and Medium issues need attention this week. The manager would add a specific date or time to his escalation rather than rely on the word "urgent."